**Q: I'm new to MCP. Is a server just a bag of functions that Claude calls, or is there more to it?**

There is more. The Model Context Protocol (MCP) defines three server-side primitives, and what separates them is who is in control:

- **Tools** are model-controlled. Claude decides when to call them.
- **Resources** are application-controlled. The host application decides what to pull into context.
- **Prompts** are user-controlled. They are surfaced as slash commands or menu items that a person picks.

The "functions that Claude calls" picture describes tools only. This three-way split is how the `resources-and-prompts.md` reference of the `build-mcp-server` skill, part of the `mcp-server-dev` plugin in anthropics/claude-plugins-official, introduces the primitives.